A server verifying a Zoom Team Chat webhook needs a signature and a timestamp, and each request Zoom sends carries both in its headers, along with a content type. The Team Chat webhook guide in the Zoom plugin for Claude names them: the signature, in the form `v0=...`, is in `x-zm-signature`; the Unix timestamp is in `x-zm-request-timestamp`; and the body format is declared by `content-type: application/json`. In Node.js the guide reads the first two like this:

```javascript
const signature = req.headers['x-zm-signature'];
const timestamp = req.headers['x-zm-request-timestamp'];
```